To avoid flooding the Claude API, a flashcard generator's test runner lets only a few requests go at once. Cases near the end of the list show huge response times, since their clocks include waiting for a slot and formatting the cards afterwards.

Neither local queueing behind a semaphore (the limiter on concurrent requests) nor post-processing belongs in an eval's model-latency column. In this Python sketch, `call_app` and `format_cards` are the app's own functions:

```python
wall_start = time.monotonic()
async with semaphore:
    start = time.monotonic()
    response = await call_app(case)
    model_latency = time.monotonic() - start
cards = format_cards(response)
wall_clock = time.monotonic() - wall_start
```

Model latency covers the final successful request only, so any client-side retries and backoff sleeps must be excluded as well. Total wall-clock time is optional and is recorded as its own figure when useful.